`stop_reason: "end_turn"` is what the Claude Messages API returns most often, and it means Claude completed its response naturally. The Python handler below prints each text block in that case. It doesn't wait for async tools: a tool call that you answered with `status: "running"` may be unfinished when Claude ends its turn, and you send that call's result when it's ready.

```python
client = anthropic.Anthropic()

response = client.messages.create(
    model="claude-opus-5-6",
    max_tokens=1024,
    messages=[{"role": "user", "content": "Hello!"}],
)
if response.stop_reason == "end_turn":
    for block in response.content:
        if block.type == "text":
            print(block.text)
```